An engineering manager is weighing whether to build her team's integrations on the Model Context Protocol (MCP). Her director asks a blunt question: does anyone formally steer this protocol, or do changes just happen?

SEP-932, created on 2025-07-08, is the proposal that speaks to this. It established the formal governance model for the MCP project, defining the organizational structure, the decision-making processes and the contribution guidelines needed for transparent and effective stewardship. It introduced a hierarchical structure with clear roles and responsibilities. It also introduced the Specification Enhancement Proposal (SEP) process, the mechanism for managing changes to the protocol.

The manager can therefore report that MCP received both a defined structure and a defined change process through SEP-932. Because that proposal is Final and kept as a historical record, she should take authoritative requirements from the current MCP specification and its changelog.